**Which headers should a wrapper function expose?**

Darnell maintains his team's hand-written HTTP client. He is adding a function that archives a store of agent credentials and must decide which request headers callers may set, and which types they take.

The call he wraps is the Claude API's beta Archive a Vault endpoint, `POST /v1/vaults/{vault_id}/archive`. A vault stores credentials for agents to use during sessions. The endpoint accepts three headers, each marked optional:

- `anthropic-version`, a string
- `anthropic-beta`, an array of `AnthropicBeta` values
- `anthropic-workspace-id`, a string

Darnell gives his function two optional string arguments and one optional list argument for the beta values. Although all three are optional, the documented example requests do set two of them, as `anthropic-version: 2026-10-21` and `anthropic-beta: managed-agents-2026-04-01`, so he uses those values as his defaults.